**I finished the video and exercise in Claude Academy's "AI capabilities and limitations" lesson for teachers. What am I supposed to take away and act on?**

The lesson, part of Claude Academy's AI Fluency for K-12 Educators course, closes with a reflection that asks for two concrete choices. Name one task that you will hand off to AI, and name one task that you will verify. Base both picks on what you now understand about how generative AI works, from its training data to its tendency to sound confident when it is wrong. Your notes from testing Claude on a topic you know well are useful evidence for deciding which task belongs in which category.